**Executor called my tool and the advisor together. Which do I handle?**

*Okay, slightly confusing one. I use Claude's advisor tool next to my own client tools. One response called both, ended with `stop_reason: "tool_use"`, and has no advisor result. Do I wait for the advice, or trigger it somehow?*

Just handle your own tool the normal way. In the Messages API, when the executor model invokes a client tool (one your application runs) in the same turn as the advisor tool (beta), the response stops with `tool_use` and the advisor call stays pending.

Run your tool and send its `tool_result` blocks as you always would. The pending advisor call executes at the start of that next request. Keep the advisor tool in `tools` on that request, since it must be present whenever a call is pending.